**Must I call `close()` on my desktop toolset by hand after the agent finishes, or does it work in a `with` block?**

A `with` block works. An instance of your subclass of the beta class `BetaAbstractComputerToolset20260801` is a context manager in the Claude Python SDK, and the same object goes straight into the tool runner's `tools` list:

```python
from anthropic import Anthropic

client = Anthropic()
with MyDesktop(
    display,
    confirm=lambda context: ask_user(f'Allow the "{context.member}" tool?'),
) as desktop:
    runner = client.beta.messages.tool_runner(
        model="claude-opus-5-6",
        max_tokens=1024,
        tools=[desktop],
        messages=[
            {"role": "user", "content": "Open the text editor and type hello."}
        ],
    )
    for message in runner:
        print(message)
```

`MyDesktop` is your driver, `display` is your desktop wrapper, and `ask_user()` is your function that asks a person. `confirm` is required here because this driver implements `type` and `key`.